**Q: We run our own workers for Claude Managed Agents. If a work item gets claimed from the queue but nobody ever acknowledges it, is there a way for our TypeScript poller to pick it back up?**

There is: set `reclaimOlderThanMs` on the work poller, which you create in TypeScript with `new WorkPoller()`. The work poller is the SDK helper that polls a self-hosted environment's work queue and hands you each claimed session. With this option, it reclaims work items that were claimed but never acknowledged within the number of milliseconds you give.

The other SDKs offer the same option under their own naming. Python's `work.poller()` takes `reclaim_older_than_ms`, and Go's `environments.NewWorkPoller()` uses `ReclaimOlderThanMs`. The unit is milliseconds in all three. Managed Agents is a beta feature.